A rep who knows what a prospect's CEO is talking about can shape the pitch to match. To supply that knowledge, the S&P Global plugin's Sales / Business Development tear sheet calls for 3-5 labeled themes backed by data points, with sample labels such as "Margin Expansion" and "International Growth". Each one states a current concern of the company and the evidence for it. Recapping earnings is ruled out, as is copying bullets from the equity research version. These themes appear under the heading Strategic Priorities & Management Commentary.